Priya builds embedded firmware, and her company runs Claude Desktop on third-party inference. She has been pasting issue text into chats by hand. IT tells her that GitHub access is now set up, and she expects to be handed a token.

She doesn't need one. Her admin configured the local GitHub connector, a copy of github-mcp-server built into the app, and registered an OAuth app for it:

```json
{
  "name": "GitHub",
  "server": "github",
  "clientId": "OAUTH_APP_CLIENT_ID_FROM_STEP_1"
}
```

Because this `managedMcpServers` entry has a `clientId`, the first time Priya opens the connector Claude Desktop shows a short code and opens GitHub's device-authorization page in her system browser. She enters the code, reviews the access being requested, and approves it. The sign-in fails if the admin didn't select **Enable Device Flow** on the OAuth app.